**Q: I piped a 25MB log into `claude -p` and it quit with an error. I thought stdin could be any size?**

It can't. Claude Code caps stdin piped into `claude -p` at 10MB. Going over the cap makes Claude Code exit with a clear error and a non-zero status, so a script can detect the failure from the exit code.

For inputs above 10MB, skip the pipe. Write the content to a file, then reference that file's path in the prompt:

```bash
claude -p "Concisely explain the root cause of the build error in build-error.txt" --allowedTools "Read"
```

The `--allowedTools` option auto-approves the tools you list, in this case `Read`. Smaller inputs can still be piped in with something like `cat build-error.txt | claude -p '...'`.